# Terminal exercise: diagnosing a failed document delete with curl

This exercise uses the Claude Compliance API from a shell. `BASE_URL` holds the API host, `KEY` holds your key, and `DOC_ID` is a text project document ID of the form `claude_proj_doc_...`. Project files are a separate kind of attachment, and the document errors below do not apply to them.

**Step 1: the delete.**

```bash
curl -i -X DELETE -H "x-api-key: $KEY" \
  "$BASE_URL/v1/compliance/apps/projects/documents/$DOC_ID"
```

Suppose the response is a 404 `not_found_error` reading `No project document found with the provided id, or it has already been deleted.` The ID either does not exist or refers to a deleted document. The document content and metadata endpoints report the same condition more briefly: `No project document found with the provided id.`

**Step 2: the current attachments.**

```bash
curl -i -H "x-api-key: $KEY" \
  "$BASE_URL/v1/compliance/apps/projects/$PROJECT_ID/attachments"
```

Two outcomes are worth practicing.

*The list loads and the document is not in it.* The document was deleted. When metadata is all you need, look up its `claude_project_document_uploaded` activity record, which identifies the uploader, the time and the project. The record does not contain the document's name.

*The list call itself returns 404.* The message `No project is found with the provided id.` is about the project, and the project detail and collaborators endpoints use the same words. `DELETE /v1/compliance/apps/projects/{project_id}` phrases it as `No project found with provided id, or it has already been deleted.` Normally the project is nonexistent or deleted, yet an existing one can also trigger these messages, since the API doesn't return every project in the new projects experience.